A café owner hesitates before letting software handle her supplier payments, because she fears money could leave her account without her seeing it. In Qonto's Claude-powered AI agents, any action with a financial or customer relationship impact requires user confirmation. According to Anthropic's case study, the review screen shows just enough to approve a transfer or judge whether an insight's data is accurate. On the most sensitive use cases, deterministic checks sit alongside the model in the architecture. Sophie Cornay, Business Unit Manager of Qonto's AI Lab, said "Regulation is our moat" and described the principle: "the agent can prepare, the agent can recommend, the agent can give the insights, but the user makes the decision. AI doesn't reduce responsibility, it changes where it sits."